**Does `anthropic` 1.x silently strip `top_k` from batch requests?** I assumed that since the Python SDK dropped the sampling arguments, leftover keys in my `messages.batches.create()` payloads are now harmless no-ops.

They are not stripped. What changed for batches is the type definition: the TypedDict describing each request's `params` no longer lists `temperature`, `top_p` or `top_k`, so a type checker such as `pyright` or `mypy` flags the key. At runtime the SDK still forwards it.

A leftover key therefore reaches the Claude API, where the model and API version decide its fate. Claude Opus 4.7 and later return a 400 for any request carrying one, and API version `2026-10-21` rejects all three on every model. Delete the keys you don't need instead of counting on the SDK to discard them.